**Q: I run a small MCP server and want to offer event webhooks, but what keeps clients from piling up subscriptions until I run out of resources?**

SEP-3415, the Model Context Protocol (MCP) Events Extension (created 2026-10-05, status Final), gives you two controls against subscription flooding. The first is `ResourceExhausted` limits. The second is the TTL (time to live): a webhook subscription that is not refreshed expires at the TTL your server granted.

The client suggests a TTL, but your grant is authoritative. With short TTLs, a vanished client never leaks resources. A server that grants long or no-expiry TTLs explicitly accepts the retention burden and opts into persisting those subscriptions for the granted lifetime.